The `data` array in the response of `GET /v1/organizations/analytics/user_usage_report`, a legacy report for Claude Enterprise organizations that needs the `read:analytics` scope, holds the rows for the current page. Those rows are ranked by the `order_by` metric in the direction set by `order`. Each user gets one row, or several when `group_by[]` or `bucket_width` splits that user's usage. The `actor` on every row identifies the user the usage is attributed to, and it is always a `user_actor`.